Task 5 of the initiating-coverage skill, in Anthropic's anthropics/financial-services repository, lists formatting requirements for the final equity research report, a Word document. Fonts are professional ones: Calibri, Arial or similar. Headers and footers are present and include page numbers, and section breaks separate major sections. Charts and tables are placed inline with the text. No markdown syntax, such as `#`, `##` or `**`, may remain visible in the finished document.